**Q: We're porting to TypeScript and `tsc` is cheap for us. I believe the Claude Code Migration Kit would let us drop the compiler ban. Is that so?**

Yes. The Claude Code Migration Kit advises that if the target's typecheck is cheap, and it names `tsc` and `go vet` as examples, you should delete the compiler deny rules from `.claude/settings.json` and run the typechecker inside the loop. The principle it cites is that "every referee has a price, and the price decides its position." The advice depends on the check being cheap. For an expensive build, the kit's default still applies: the compiler is denied during translation and runs once per round in Step 4 through a single survey-build script.